Health permissions in Claude for iOS work differently from the app's other permissions. When Claude requests health access, the device shows the standard iOS Health permissions screen, where the user picks exactly which data types to share. Those choices can be modified at any time in Settings > Health > Data Access & Devices > Claude. Health features are in beta, require a Pro, Max, or Ultra plan, and are available only in the US.